**Claude's cost comparison picked the obviously pricier option. How do I tell whether it misread my inputs or reasoned badly?**

Look at the reasoning behind the answer, a technique called chain-of-thought verification. Use Claude's thinking feature with this setting:

```text
display: "summarized"
```

When an answer looks wrong, review the `thinking` blocks, which hold Claude's summarized reasoning. Reading them can reveal faulty logic or a faulty assumption. For your comparison, check whether Claude assumed something about the prices that your inputs never said, or whether a step in the argument doesn't follow from the one before it.

What you are reading is a summary of the reasoning. Like the other techniques for reducing hallucinations (incorrect or context-inconsistent output), it helps without guaranteeing a correct result, so confirm the figures yourself before a high-stakes decision rests on them.